**Untangling an argument about agent infrastructure**

Two engineers at a museum ticketing company disagree about hosting their refund agent. One keeps saying "it should wake up on demand," and the other answers "no, each job needs its own clean space." They are answering different questions.

Deploying self-hosted workers for Claude Managed Agents (beta, header `managed-agents-2026-04-01`) takes two decisions:

1. **How work is claimed.** An always-on worker polls the queue continuously, while a webhook-triggered worker starts polling when an event arrives.
2. **Where a session runs.** In process means the claiming worker runs the tool calls itself. Sandbox per session means a fresh sandbox for each claimed session.

The first engineer is talking about decision one and the second about decision two. Their starting point, the self-hosted sandboxes quickstart, chose always-on and in process: a single `ant` CLI worker that polls continuously and runs all sessions in one process.